**Q: Can our bootstrap endpoint hand out `entra_scope` for the Claude Office add-in? And will the build catch a typo in the scope?**

Neither, unfortunately. `entra_scope` and `graph_client_id` are both manifest-only keys. The add-in needs them to initialize NAA before it can read extension attributes or call your bootstrap endpoint, so they can't arrive through either of those layers.

On validation, the build script of the claude-for-msft-365-install plugin enforces one thing: `entra_scope` must be paired with `graph_client_id`. It does not inspect the scope string, and any non-blank value passes. Entra checks the syntax at sign-in, so a malformed scope shows up as an `AADSTS` error then rather than as a build failure.